**Q: Prereqs and setup for Ship Your First Managed Agent?**

You need Python 3.10+, Claude Code and an Anthropic API key. In a workshop, the organiser gives you the key. Clone anthropics/cwc-workshops, make a virtual environment, install the requirements, add the key, generate the log and start the app:

```bash
git clone https://github.com/anthropics/cwc-workshops
cd cwc-workshops/ship-your-first-managed-agent

python -m venv .venv
source .venv/bin/activate          # Windows: .venv\Scripts\activate

pip install -r requirements.txt
cp .env.example .env               # then put the ANTHROPIC_API_KEY in .env

python data/generate_log.py        # writes data/app.log (74k lines, not in git)
streamlit run app.py
```

The dashboard opens at `localhost:8501`, with its SRE Agent panel reading "agent offline". Then open Claude Code in the same directory, in a second terminal.